Omar's research assistant fires several calls at one server simultaneously. When one call comes back asking for more information, his code stores the returned state string in a global variable and attaches it to everything sent afterwards.

The Model Context Protocol (MCP) proposal SEP-2322, "Multi Round-Trip Requests" (created 2026-02-03, Final), scopes these values more narrowly. A server that needs more input returns `inputRequests` (its questions for the client) and `requestState` (an opaque string to echo back). Both fields affect only the client's next retry of the original request. They are not used for any other request that the client sends in parallel, such as a tool list or even another tool call.

Omar should keep both values with the single call that produced them, use them for that call's next retry, and send his other requests without them. Later protocol changes are found in the current MCP specification.